# Worked example: cleaning up three finished sessions in Claude Code

A developer has three finished background sessions in agent view, the Claude Code screen opened with `claude agents` (research preview). Each one edited code in a git worktree that Claude created under `.claude/worktrees/`.

**Session one: a plain deletion.** The work is committed and pushed, so she presses `Ctrl+X` twice on the row, and it disappears. Running `claude rm <id>` from her shell is the other way to delete a session. A week later she wants to reread the reasoning behind the fix. Deletion left the transcript on her machine, so she runs:

```bash
claude --resume
```

**Session two: a directory with no `.git` file.** This worktree directory, inside her repository, has lost its `.git` file. After she deletes the session, the directory is still on disk. That outcome is the same for agent view and `claude rm`: Claude Code leaves such a directory for the user to remove. The worktree's branch stays in the repository, so the commits on it remain available, and she removes the leftover directory herself.

**Session three: an unfinished removal.** Deleting this one produces `Worktree not removed`. The message means that Claude Code, or a user's `WorktreeRemove` hook where one is configured, didn't finish removing the session's worktree. She doesn't clear anything yet. First she pushes the commits in that worktree and copies out a notes file she wants to keep, and then she follows the steps the message gives.

A deletion can also end in refusal. When Claude Code refuses, the session stays in the list rather than disappearing.